**Rebuilding roles and model access after leaving Claude Enterprise**

Suppose an admin has defined custom roles and chosen model access settings for a company on a Claude Enterprise plan. Those choices live in the Claude Enterprise organization. When the company moves its users to the desktop app on a cloud provider, the admin should expect to repeat that setup work, because there the models offered in the picker are decided by the company's own configuration. The deployment that works this way is called Claude Desktop on 3P.